**Design note: where the cost of a Claude eval goes**

An eval is a set of test questions, each with a golden answer (the reference that Claude's output is compared to), plus a way of scoring the outputs. According to the Claude Cookbook recipe "Building evals" (March 3, 2024), two activities can make an eval time consuming and expensive, and they behave differently over time.

*Authoring.* Writing questions and golden answers can take a lot of time when there is no existing dataset and no way to create one without writing questions by hand. The recipe suggests considering Claude as a generator of the questions. Authoring is typically a one-time fixed cost, because questions and golden answers are very rarely rewritten.

*Grading.* Scoring outputs is paid for again on every run, in perpetuity, and an eval is likely to be run often. Optimizing Claude's accuracy is an empirical process of continuous improvement. Offline evaluation is how a team learns whether a prompt change improved a key metric and how it gauges whether the model is good enough to launch into production.

*Design consequence.* Quick, cheap grading belongs at the center of eval design. The first option to examine is code-based grading, where ordinary code scores the outputs. The recipe considers it by far the best method whenever an eval can be designed to allow it, because it is very fast and highly reliable. The limitation is coverage: many evaluations cannot be graded this way, and those need human or model-based grading.